# Worked example: moving an AWS CodeCommit team to HTTPS on Claude Desktop 3P

Priya administers Claude Desktop on third-party (3P) for a team whose repositories are in AWS CodeCommit. The developers have Claude run `git` in chats and tasks, and their clones use SSH. Git over SSH to CodeCommit will stop working in chats and tasks, so she plans the move to HTTPS ahead of January 4, 2027.

She starts with the list of allowed hosts. On 3P that list is `allowedEgressHosts`. A search of her configuration finds no setting by that name, so she tries the earlier name, `coworkEgressAllowedHosts`, and finds it there. Had her organization used the Enterprise Admin Console, the list would be under **Organization settings > Desktop 3P > Capabilities > Allowed egress hosts**.

The CodeCommit entry in the list ends in `:22`. On 3P, an entry with that ending for either AWS CodeCommit or Azure DevOps means the administrator should allow the service's HTTPS host on port 443. Priya allows the CodeCommit HTTPS host on port 443.

Next she writes to the developers with two instructions: set up HTTPS credentials for AWS CodeCommit, and change each clone's remote to the repository's `https://` URL. A developer named Tomas has three clones, so he changes three remotes.

A colleague who manages Claude for Government asks where the equivalent list is. In that deployment it is **Allowed network hosts**, in the admin portal under **Settings > Config > Sessions and access**. CodeCommit users there make the same credential and remote changes.